A skipped question, or one the user can't answer, should produce no edit to the plugin being customized. Whatever value was there before remains. For a generic template being set up for the first time, that means the `~~`-prefixed placeholder, such as `~~Jira`, is kept as it is and not replaced. Claude receives this instruction in Phase 3 of the cowork-plugin-customizer skill, which Anthropic publishes in its knowledge-work-plugins repository.